Olivier leads quality assurance for a mobile app. The autonomous testing helper in his Claude Code plugin lists a single trigger, worded exactly as he would say it. His testers phrase requests differently, and there are jobs for which the helper is the wrong choice.

The agent-development skill in Anthropic's plugin-dev toolkit (repository anthropics/claude-plugins-official) lists best practices for the `description` field, which defines when Claude should trigger an agent. The field's prose summary should name 2-4 trigger scenarios. It should cover both proactive triggering, where the assistant invokes the agent itself, and reactive triggering, where the user requests it. It should cover different phrasings of the same intent. It should also be specific about when not to use the agent.

Olivier expands his one trigger to two to four scenarios of both kinds, adds his testers' wordings, and states which jobs are excluded.